**`allowManagedPermissionRulesOnly` and VS Code permission cards**

`allowManagedPermissionRulesOnly` affects the permission cards that Claude Code shows in VS Code. Claude Code 2.1.331, released November 23, 2026, changed those cards to offer only Yes and No when two conditions hold together: the setting is set, and the card would offer an allow rule. On such cards, key 2 was changed to answer No.